**I'm building a little internal page that shows our Claude external key configs. What fields might I see when I retrieve one?**

The example 200 response of the Claude API's Get External Key endpoint, `GET /v1/organizations/external_keys/{external_key_id}`, contains nine top-level fields: `id`, `attachment`, `created_at`, `updated_at`, `display_name`, `geo`, `provider_config`, `type` and `user_profile_id`. They belong to an `ExternalKey` object, a CMEK external key config:

```json
{
  "id": "ekey_01SDCCSbTxrXDpWc1phhtcfK",
  "attachment": {
    "type": "attached"
  },
  "created_at": "2024-10-30T23:58:27.427722Z",
  "display_name": "prod-us-key",
  "geo": "us",
  "provider_config": {
    "kms_arn": "arn:aws:kms:us-east-1:111122223333:key/abcd1234-5678-90ab-cdef-000011112222",
    "type": "aws",
    "region": "us-east-1",
    "role_arn": "arn:aws:iam::111122223333:role/anthropic-cmek"
  },
  "type": "external_key",
  "updated_at": "2024-10-30T23:58:27.427722Z",
  "user_profile_id": "uprof_01SDCCSbTxrXDpWc1phhtcfK"
}
```

These values are sample data. Both `attachment` and `provider_config` are nested objects with a `type` of their own, distinct from the top-level `"external_key"`.